**Restricting an environment's network while keeping package managers**

A Managed Agents cloud environment can have limited networking and still allow package managers. The setting that expresses this is `networking: {type: limited, allow_package_managers: true}`, nested in the environment's `config`. To track it in a repository, write the environment create body as YAML in a file like `environments/cloud.yaml` and sync it with the Anthropic CLI's `ant apply`, available for this purpose from `ant` 2.18.0.

```yaml
name: summarizer-env
config:
  type: cloud
  networking: {type: limited, allow_package_managers: true}
```